**`gitOperation` on `BashOutput` (TypeScript Agent SDK)**

`gitOperation` is an optional object on `BashOutput`, the `Bash` tool's result type in the TypeScript Agent SDK. Its four optional members report a `commit`, a `push`, a `branch` operation or a `pr` (pull request) action. Claude Code reports a `gh pr reopen` command as the `reopened` action, which requires Agent SDK v0.3.234 or later.

```typescript
type BashOutput = {
  // other fields omitted
  gitOperation?: {
    commit?: { sha: string; kind: "committed" | "amended" | "cherry-picked"; branch?: string };
    push?: { branch: string };
    branch?: { ref: string; action: "merged" | "rebased" };
    pr?: {
      number: number;
      url?: string;
      action: "created" | "edited" | "merged" | "commented" | "closed" | "reopened" | "ready" | "draft" | "auto-merge-enabled" | "auto-merge-disabled";
    };
  };
};
```